`onAICompanionFeatureSwitchRequestResponse` is the Zoom Meeting SDK for Windows callback that delivers the response to the app's own request to toggle AI Companion features. It carries three bools: `bTimeout`, `bAgree` and `bTurnOn`. The partner-built Zoom plugin in Anthropic's knowledge-work-plugins repository treats the request as approved when `bTimeout` is false and `bAgree` is true.

```cpp
void onAICompanionFeatureSwitchRequestResponse(
    bool bTimeout, bool bAgree, bool bTurnOn) override 
{
    // Response to our request
    if (!bTimeout && bAgree) {
        // Request approved
    }
}
```